The inclusion proof endpoint, `GET /v1/compliance/transparency_log/inclusion`, locates events in the Access Transparency transparency log (beta, Compliance API) by position only. It offers no lookup by activity ID. You always have the position, because the leaf index arrives on the event that the Activity Feed serves. The proof you receive is then checked against the event bytes you fetched from that feed.